**`anthropic.types.ModelListParams` in the Python SDK 2.0.0**

`anthropic.types.ModelListParams` describes the parameters of the non-beta model listing in the Claude Python SDK. From version 2.0.0 of the `anthropic` package, the first on API version `2026-10-21`, it has no `betas` key. The methods match: giving `betas` to `client.models.list()` or `client.models.retrieve()` is a `TypeError`, and a type checker flags the call too. Beta headers go through the beta namespace:

```python
page = client.beta.models.list(betas=[beta])
```